**Q: Which numbers does growth-pulse use to judge ad campaigns?**

In Anthropic's small-business plugin, the growth-pulse skill's campaign return view has two metrics with default color cutoffs.

Return on ad spend, which compares what ads bring in with what they cost, is green at 3x or better, yellow at 1.5x to 3x, and red below 1.5x.

Cost per lead is judged by its trend. It is green when flat or falling, yellow when rising 0% to 25%, and red when rising more than 25%.

A campaign returning 2x while its cost per lead climbs 30% would be yellow on the first and red on the second. The skill's thresholds file says its defaults should be tuned to the owner's actual targets.